The payroll-prep skill in Anthropic's small-business plugin includes job costing rules for businesses that track labor to jobs. Claude is told to allocate wages expense by the job hours already captured on the timesheets. The allocation uses fully burdened cost, meaning wages with the owner's burden rate loaded on top, when the owner has given such a rate. Without one, Claude allocates raw wages and labels them as raw wages.